# Glossary: five signals in Plugins API responses

The Plugins API, available to Claude Enterprise organizations only, manages plugins, their versions and their marketplaces. Its responses carry several fields and headers that tell a client what to do next.

**`next_page`.** List endpoints return this opaque cursor in the body. Copy it untouched into the `page` parameter of the following request, and stop when it comes back `null`. A client should never parse, edit or build a cursor.

**`retry-after`.** This header accompanies `429 Too Many Requests` and holds a number of seconds. The refusal can come from a rate limit, from a brief shortage of capacity for another upload, served-version change or validation, or, for an upload, from the organization exceeding its content-scan rate. Every cause gets the same treatment: wait that long, then retry.

**`x-should-retry: true`.** It can appear with a `503` when several installation-setting writes (which control who can use a plugin) reach the same plugin simultaneously. This is separate from the rate limits. Resending after a second or two is safe, and sending one write at a time per plugin is the recommended pattern.

**`request_id`.** Error bodies use the standard Claude API error shape, and this top-level value is the one to quote when contacting support.

**`error.details.error_code`.** It is present when one status has several causes that need different handling, such as `plugin_name_taken`. Beside it, `error.details.plugin_id` or `error.details.plugin_version_id` names the plugin or version when the cause involves one.

Error codes are an open set. The same is true of component types, `reach`, scan fields and marketplace `source`: new values can arrive at any time, and a client should treat an unfamiliar one as an ordinary unknown string instead of failing.